# Questions and answers for operators of self-hosted Claude Managed Agents

**How does a team get access?**
Contact your Anthropic account team to request access to self-hosted Claude Managed Agents.

**What comes first when something breaks?**
Make sure that the deployment is on the latest release, unless you are in the middle of an upgrade or a rollback.

**A release won't start and the log shows `'server' has invalid keys: {setting}`. What does that mean?**
Your configuration includes a setting that the release being started doesn't have. Delete the setting named in the message, then run the same command again. Kubernetes deployments keep these settings in the server values file, under `server.config`.

**A Docker Compose upgrade stops because `CMA_PG_USER` has no value. Which directory do I work in?**
Work in the old Compose directory, in a terminal set up as for preparing the new release. The `keep-names.sh` script, which writes your database and volume names into `.env`, ships in the new directory but is run from the old one:

```bash
docker compose up -d
sh "<new-directory>/keep-names.sh" && cp .env "<new-directory>/"
```

Substitute the new Compose directory's full path for `<new-directory>`. If the script failed or didn't run the first time, copy `compose.config.yaml` to the new directory as well.

**Why does the old stack have to be started for that?**
The script reads the old containers, so `docker compose up -d` comes before it.

**What follows the copy?**
The `cp` command overwrites the new `.env`, so reapply your edits for the new release in each file that was overwritten. Then, from the old directory, carry on with the step that starts the new release, which stops the old stack first.